**Re-serialization and the preserved-thinking check**

Re-serialization is an application rebuilding conversation history from its own data structures before sending it again. The Claude API's prefix check, which verifies that the conversation before a replayed `thinking` block is unchanged, catches changes introduced this way. A diagnostic capture reconstructed from ORM or domain objects hides them, so it cannot show the cause. Record the requests at the HTTP layer instead.